Ninth of 76 pull request authors across a whole repository is where a product manager landed within three months of her first commit on March 24. She was the product manager for Rowan, the financial agent Rocket Money built on Claude, and her rise illustrates the broader set of people writing code there. That widening accounts for much of the team's 11x growth in monthly commits, which went from 11 to 128 between December 2025 and July 2026.